**Q: My pull request to the `ant` CLI puts a new feature behind a switch and adds a couple of public options. What would a reviewer following the repo's instructions object to?**

Three rules in the REVIEW.md of anthropics/anthropic-cli are worth checking, and each describes a finding that reviewers report as Important, alongside functional bugs. First, any new public name, parameter or option that your PR description does not list gets reported, so name those options in the description. Second, reviewers flag a behavior change that still applies when the PR's feature is switched off. Third, they report any violation of the repository's `CLAUDE.md` file, and they are told to quote the rule that was broken.